**Python SDK, Claude Enterprise: one call for a managed member who should end up in a specific group?**

Yes, `client.organization.invites.create` handles the role and the group together:

```python
client = anthropic.Anthropic()

invite = client.organization.invites.create(
    email="newhire@example.com",
    role="managed",
    rbac_group_ids=["rbac_group_01UvWxYzAbCdEfGhIjKlMn"],
)

print(invite.id, invite.status, invite.expires_at)
```

This sends the invitation email and returns the invite, whose `expires_at` the server sets. The group is assigned once the person accepts. Use an Enterprise Admin API key carrying both `write:members` and `write:rbac_groups`; the `managed` role and the group list each call for the second scope. Organizations whose identity provider provisions users through JIT or SCIM can't create invites this way.